**Values accepted by `advisorModel` in Claude Code**

`advisorModel` takes a string naming the model that answers Claude's calls to the server-side advisor tool. The string is either an alias (`"fable"`, `"opus"` or `"sonnet"`, each resolving to Claude Code's current default version of that family) or a full model ID such as `"claude-opus-5-5"`. The key works in any settings file: user, project, local or managed. The advisor must be at least as capable as the main model, and `"fable"` requires Fable access. The advisor is deprecated and turns off starting in January 2027.

```json
{
  "advisorModel": "opus"
}
```